# How to turn JWKS polling back on for a Claude API federation issuer

A federation issuer is an external OIDC identity provider registered with an organization in the Claude API. JWKS polling for an issuer is paused automatically by the system. An administrator can resume it through the `jwks_polling_disabled` parameter of the Update Federation Issuer endpoint.

**1. Get the right credential.** Run `ant auth login --scope org:admin`, or use a token from a workload identity federation rule. The endpoint needs an OAuth access token carrying `org:admin`, and it refuses Admin API keys.

**2. Send `false`.** Put the issuer's ID in `FEDERATION_ISSUER_ID` and the OAuth access token in `OAUTH_TOKEN`, then POST a JSON body:

```bash
curl https://api.anthropic.com/v1/organizations/federation_issuers/$FEDERATION_ISSUER_ID \
    -H 'Content-Type: application/json' \
    -H 'anthropic-version: 2026-10-21' \
    -H "Authorization: Bearer $OAUTH_TOKEN" \
    -d '{"jwks_polling_disabled": false}'
```

`false` is the only boolean value that this parameter takes. A request with `true` is rejected, so the parameter cannot be used to pause polling by hand.

**3. Read the response.** The reply is the issuer object, with `type` set to `"federation_issuer"`. The request parameter and the response field have different names: you send the boolean `jwks_polling_disabled`, and the object reports a timestamp field called `jwks_polling_disabled_at`. The nested `poll_status` object has three fields:

```json
"poll_status": {
  "consecutive_failures": 0,
  "last_fetched_at": "2019-12-27T18:11:19.117Z",
  "next_poll_at": "2019-12-27T18:11:19.117Z"
}
```

The same object also carries `id`, `name`, `issuer_url`, `jwks`, `check_jti` and `max_jwt_lifetime_seconds`, along with timestamps and actor IDs for creation, update and archival.